Hamid teaches cooking classes and wants Claude to follow the same steps every time he plans a session menu. He has never packaged a workflow for Claude and would like guidance while he builds one.

Anthropic's Complete Guide to Building Skills for Claude points to skill-creator, itself a skill, which helps people build skills and iterate on them. It is available in Claude.ai through the plugin directory, or as a download for Claude Code. To invoke it, the guide gives this prompt:

```
"Use the skill-creator skill to help me build a skill for [your use case]"
```

Hamid works in Claude.ai, so he gets skill-creator from the plugin directory. He replaces the bracketed part with his own use case, planning menus for cooking classes, and sends the prompt.